**Small team here, no dedicated Anthropic rep. Who do we talk to about offering Enterprise Frontier Safeguards to the customers using our Claude features?**

Contact the Anthropic sales team at https://claude.com/contact-sales. Companies that have an Anthropic account team ask that team instead. Either way, the conversation is required: your company needs Anthropic's approval to offer Enterprise Frontier Safeguards (EFS) to its customers, and the offering is in beta.

There is an ordering to watch. If your company isn't yet approved to use EFS itself, apply for EFS first. Should you serve Claude on Amazon Bedrock, follow the guide "Offer Enterprise Frontier Safeguards on Amazon Bedrock" to apply and set up EFS there.